**Sessions and threads in Claude Tag**

A session in Claude Tag, which is Claude in Slack, belongs to a thread: each thread runs its own. The session carries the whole conversation into every reply Claude writes. For that reason, follow-ups on the same task should stay in the same thread, where Claude already has the context. A new task is a different matter and should get a new thread with a fresh session.